Diego wants to trace why Claude deleted the wrong test fixture last Tuesday. His terminal scrollback is gone, and part of the work was handed to a helper agent.

Claude Code saved the record. Each conversation lives in its own file:

```
~/.claude/projects/<project>/<session>.jsonl
```

It contains the messages, tool calls and tool results, and also the system prompt, tool definitions and parameters of the requests sent to the model. For the delegated work, Diego should look at the transcripts of subagents, the specialized agents with their own prompt and tools. They share the format of the main transcript and sit here:

```
~/.claude/projects/<project>/<session>/subagents/
```

Time is limited. When the parent transcript grows older than `cleanupPeriodDays`, which defaults to 30 days, Claude Code deletes it and the subagent transcripts go with it.